**Q: We'd like to give the claude-code-security-review action our own guidance on what to look for and what to ignore. Is there a way to feed it instructions?**

Two optional inputs of the GitHub Action serve this purpose, and each takes the path to a text file. `custom-security-scan-instructions` points to a file of custom security scan instructions, whose contents are appended to the audit prompt. `false-positive-filtering-instructions` points to a file of custom instructions for false positive filtering, the stage that removes low-impact or false-positive-prone findings.

Neither input has a default value, and neither is required. Use the first to add your guidance to the scan itself and the second to tune which findings get filtered out.